**Swapping the sheet music mid-lesson**

In a piano-practice app, a student uploads a score, discusses it, then uploads a corrected version. The app deletes the old file on replacement, assuming that the server-side conversation already has its own copy.

It doesn't. The app uses message threads on the Claude API (Messages API beta, header `message-threads-2026-08-12`), and a thread holds three things: the conversation that the API sends to the model, the `system` and `tools` from the create request, and a fingerprint of the fixed fields, which the API uses to check later requests. Files are held by reference only.

Earlier turns still point at the first score, so it has to remain available for as long as the thread is in use, along with every other file in the conversation. Add the corrected score in a new message and postpone deletion until the app stops using that thread.